**Does Anthropic's Zoom plugin have anything that tells me which OAuth scope goes with which Zoom API call? I'm new to this and don't know how the scope strings are built.**

Yes. The Zoom plugin, at `partner-built/zoom-plugin` in the `anthropics/knowledge-work-plugins` repository, has an OAuth skill with a reference file named `granular-scopes.md`. It pairs Zoom API endpoints with their granular OAuth scopes and cites developers.zoom.us/docs/integrations/oauth-scopes-granular as its origin.

Zoom Phone scopes in that file take the form `phone:<action>:<resource>`, optionally followed by `:admin` or `:master`. In `phone:read:audio:admin`, for instance, the action is `read`, the resource is `audio`, and the suffix is `:admin`.